To join a Zoom Video SDK session from a Windows app, three things should be in place. The fields `sessionName` and `userName` and the role type need to be resolved beforehand, the backend has to generate the session's JWT token, and the app's SDK Key/Secret belong on the server side. This list is the credentials check in the 5-Minute Preflight Runbook for Video SDK Windows, shipped with the partner-built Zoom plugin in Anthropic's anthropics/knowledge-work-plugins repository.